The backend API layer described in the Zoom plugin's phone skill has two connections below it in the Zoom Phone architecture. One leads to the Zoom Phone REST APIs, which cover call history, call handling and contacts. The other leads to a webhook endpoint for events in the `phone.*` family. The Zoom plugin is a partner-built Claude plugin for planning, building and debugging Zoom integrations, published in Anthropic's knowledge-work-plugins GitHub repository.